**`credential.id()` as the handle for token rotation (Claude Managed Agents, Java)**

`credential.id()` identifies a credential stored in a vault, the beta Claude Managed Agents container for MCP server credentials. The `credential` object is what `credentials().create` returned. In the Anthropic Java SDK, that ID is the first argument of `credentials().update`, the call that gives an existing MCP OAuth credential new tokens, for example after a token refresh.

```java
client.beta().vaults().credentials().update(credential.id(),
    CredentialUpdateParams.builder()
        .vaultId(vault.id())
        .auth(BetaManagedAgentsMcpOAuthUpdateParams.builder()
            .accessToken("xoxp-new-...")
            .expiresAt(OffsetDateTime.parse("2026-05-15T00:00:00Z"))
            .refresh(BetaManagedAgentsMcpOAuthRefreshUpdateParams.builder()
                .refreshToken("xoxe-1-new-...")
                .build())
            .build())
        .build());
```